**Q: I assumed an MCP tool has to share its name with the Python function behind it, so I've been renaming functions. Is that necessary?**

It isn't. In the MCP Python SDK, the tool's name comes from the `name` argument of `@mcp.tool`, and it can differ from the function name. In this version 1 example, the function is `read_document`, but the tool is exposed as `read_doc_contents`:

```python
from mcp.server.fastmcp import FastMCP
from pydantic import Field

mcp = FastMCP("DocumentMCP", log_level="ERROR")
docs = {"plan.md": "The plan outlines the steps for the project's implementation."}

@mcp.tool(
    name="read_doc_contents",
    description="Read the contents of a document and return it as a string."
)
def read_document(
    doc_id: str = Field(description="Id of the document to read")
):
    if doc_id not in docs:
        raise ValueError(f"Doc with id {doc_id} not found")
    return docs[doc_id]
```

Matching names also work: a function called `edit_document` can be given the tool name `edit_document`. The `FastMCP` import requires version 1, since version 2 renamed it `MCPServer`.